**Four mistakes in Claude API loops that remind a quiet agent**

An agent loop can count the steps that show the user nothing and then append a turn-scoped system message (a beta `system` entry with `"clear_at": "next_user_message"`) asking Claude for an update. These four errors break that pattern.

**1. Counting silence under `display: "omitted"`.** That thinking setting returns every `thinking` block empty, which makes the count wrong. Request `"display": "updates"` (beta header `thinking-display-updates-2026-08-18`), where a thinking block with text is a progress update.

**2. Treating any block as speech.** A tool call tells the user nothing, and an empty block doesn't either. The Python SDK loop guards both cases that count:

```python
match block.type:
    case "text" if block.text:
        print(block.text)
        spoke = True
    case "thinking" if block.thinking:
        print(f"[update] {block.thinking}")
        spoke = True
```

The `tool_use` case, not shown here, builds a tool result and leaves `spoke` alone.

**3. Reminding without a limit.** Repeating the message for as long as the agent stays quiet carries a risk: Claude Sonnet 5.5 may take frequent text that follows tool results for a prompt injection. Two or three reminders is the ceiling for a turn that remains silent.

**4. Deleting old reminders.** A reminder's instruction ends at the next user message, so removing it can look like harmless cleanup. Leave it in `messages`, together with each assistant `response.content`. An unedited history is what keeps the prompt cache matching and keeps the thinking blocks that come later valid.